Dana runs a two-person bookkeeping software company and already uses Claude every day. She has no marketer on staff and wonders whether anything she can add to Claude covers getting the product in front of buyers. The Claude marketplace lists a connector called Revnu at claude.com/marketplace/plugins/revnu. Its listing describes it as "Your AI growth agent for GTM: marketing, sales, SEO, AI search, content, ads and launches." GTM stands for go-to-market, the work of bringing a product to customers. That one line names seven areas, and they match Dana's gap, from showing up in search results to announcing a new release. The listing page has an "Add to Claude" link, which opens in a new tab.